**Validating agent configurations before sending them**

A team that checks its Claude Managed Agents definitions with its own validator has to allow two data types for one setting. A string is valid when it is `low`, `medium`, `high`, `xhigh` or `max`, and an object like `{"type": "high"}` is valid as well. A check that allowed only strings would reject input that the API accepts. The setting in question is `effort`, found within the agent's `model` object:

```json
{"model": {"id": "claude-opus-5-6", "effort": {"type": "high"}}}
```